An engineer on a warehouse-scheduling product wants each logistics client's Claude usage charged to that client's own Claude organization. He has never run the flow and doesn't want a paying client to be his first attempt.

Linked billing on the Claude API fits the goal. It is a beta feature of Claude Platform OAuth apps: a customer approves the app, and the app then bills requests to that customer. Anthropic's guide "Link and bill a customer" covers both steps and begins with a test customer, which is the trial run he wants. It is at https://platform.claude.com/docs/en/manage-claude/oauth-apps/linked-billing/link-and-bill-a-customer.

Two details matter during the trial. Only requests that send `billing_policy` need the beta header `user-profiles-billing-2026-10-01`. Also, removing the test user who approved a connection from the app's **Test users** list ends that connection, and no email goes to the customer.